Each time a runner uploads a training log to a marathon-coaching site, the Go upload handler defines the coaching assistant from scratch and then puts it to work. A reviewer asks why the same definition is being sent again on every upload.

It does not have to be, because agents in Claude Managed Agents are persistent. An agent, the stored assistant definition, is created once and referenced by ID afterwards. The site should call `agents.New` (`client.Beta.Agents.New` in the Anthropic Go SDK) during setup and save the returned `agent.ID`. The upload handler then only starts a session, a single run, by passing that saved ID to `sessions.New` (`client.Beta.Sessions.New`):

```go
Agent: anthropic.BetaSessionNewParamsAgentUnion{OfString: anthropic.String(storedAgentID)},
```

`storedAgentID` is the value kept from setup, and it is the same for every upload. In production, the create call belongs in setup and stays out of the request path.